Server-managed settings and a Claude apps gateway's `code` settings change how a Code session in Claude Desktop on third-party (3P) treats the device's Claude Code managed settings, the administrator policy for Claude Code. A session that gets either kind ignores most keys in the device's managed settings by default. The administrator therefore adds the key to the server-managed or gateway settings too, unless the guide that calls for the key rules those out. Both kinds of settings also apply to Claude Code outside Claude Desktop, such as in the terminal.